# Where protected health information lives in a Claude API request

Protected health information (PHI) includes any health information that is individually identifiable. An organization with HIPAA readiness and a signed Business Associate Agreement (BAA) can process PHI with supported Claude API features, and doing so correctly starts with knowing which data is expected to carry it.

Three places typically hold PHI. The first is message content, meaning both the prompts an application sends and the responses Claude returns. The second is attached files, such as images and PDFs. The third is easy to overlook: file names and metadata associated with message content.

Other data is not expected to contain PHI under the BAA. That group consists of workspace names, user information (name, email, phone number), billing data, and support tickets.

JSON schemas travel with a request but are handled differently from messages. When a request uses structured outputs, or a tool with `strict: true`, the API compiles the schema into a grammar and caches that grammar apart from message content. The cached schema does not get the PHI protections that prompts and responses get. PHI therefore must not appear in a schema's property names, `enum` values, `const` values, or `pattern` regular expressions. A schema can describe the shape of a record with a generic property such as `diagnosis`, while anything specific to a patient belongs only in message content, where HIPAA safeguards apply.

The route into Claude matters as well as the field. Message content typed into the Claude Console interface is not covered, because processing PHI through the Console falls outside HIPAA readiness. Using Console settings to enable HIPAA readiness is supported.